**What agent_toolset_20260401 identifies**

`agent_toolset_20260401` is the API identifier of the built-in agent toolset in Claude Managed Agents (beta). It goes in the `type` field of an entry in an agent's `tools` list, as in `{"type": "agent_toolset_20260401"}`. The string is not a model alias. Because it names the toolset, you do not need to update it when newer models ship. The model is chosen separately, through the `model` argument of `client.beta.agents.create` in the Python SDK.